Organization instructions let owners on Team and Enterprise plans shape how Claude responds across chat, Claude Cowork, and Claude Code, but they can't disable Claude's built-in safety guidelines or content policies. Claude won't follow an instruction that conflicts with its core training. Owners shouldn't try to use the feature to override safety behaviors.